Pulling an organization's per-skill usage from the command line depends on two conditions: the organization is on a Claude Enterprise plan, and the API key carries the `read:analytics` scope. With that key stored in `ANTHROPIC_API_KEY`, the request is:

```bash
curl https://api.anthropic.com/v1/organizations/analytics/skills -H 'anthropic-version: 2026-10-21' -H "Authorization: Bearer $ANTHROPIC_API_KEY"
```

The call sends a GET request to the beta Get Skill Usage endpoint, which answers with skill usage metrics sorted by skill name.